A telecom company's assistant serves two kinds of customers: those checking a bill and those troubleshooting a home network. Troubleshooting chats also mix easy moments with hard ones. The developer is sketching logic that picks a Claude model afresh for every message.

On the Claude API, the model should be chosen per conversation, not within one. Different kinds of traffic can run different models, so billing chats can use one model and troubleshooting chats another, decided when the conversation starts. Switching inside a conversation starts the prompt cache over and, for many pairs of models, drops the earlier model's thinking.

Within a conversation, the setting to change is effort, which controls how many tokens the model spends on thinking, text and tool calls. Its per-message form varies the level between user turns and keeps the cached prefix, so she can raise effort only for the difficult troubleshooting steps.